When a position breaches or nearly breaches a risk limit, the risk manager can receive a drafted escalation to review. Claude prepares that draft for every flag, along with an identification of the trades behind it and a first view of its seriousness. The flags themselves come from a program that tests the firm's positions against every risk limit. Anthropic's guide "The AI investment firm" sets out this workflow under the heading of investigating limit breaches.